Anthropic support and your Anthropic account team are the two contacts for unlinking a linked cloud account or moving it to another Anthropic organization. You can't do either yourself in the Verification Portal, where AWS accounts, Google Cloud projects, and Azure subscriptions are linked. Revoking the verification access that you granted in your cloud isn't a substitute, because the account stays linked after the access is gone.